A tenant administrator at an agency with nine organizations wants its analysts, who are spread across all nine, to have Code in Claude Desktop. Repeating the setup in each organization would be slow.

In Claude for Government she can do it once on the tenant Config page. Code in Claude Desktop is a simple value, so she turns it off for the tenant, picks the analysts' directory group in the scope bar, and turns it on. She chooses **Must use this value** for the group, a lock that stops an organization's own value from overriding it. For a product switch such as Claude Code, she would instead leave the tenant and organizations unset.

One limit remains: she can't also lock the feature off for everyone else, because that lock would apply to the group too. An organization can still turn it on for its own members.